A cell lead notices that availability has vanished from the machine boxes on the floor map since the plant confirmed its thirtieth machine. He asks whether something broke.

The map changed density. The `daily-production-report` skill in Claude for Manufacturing must keep its floor schematic readable at page width, so it picks a mode from the count of confirmed machines drawn and names that mode in the caption:

| Machines | Mode | Each machine shows |
|---|---|---|
| Up to 24 | Full | Name, OEE, availability, state word |
| 25 to 60 | Compact | Name, OEE, state word |
| More than 60 | By area | One schematic per zone |

With 30 machines the plant is in Compact mode, where availability stays in the OEE (overall equipment effectiveness) table below the map. These cutoffs are starting values, to be tuned against real plants.